`platform` also settles where the Anthropic Terraform provider finds its credentials on a cloud platform. The value `"google_cloud"`, for Claude Models on Google Cloud (Anthropic managed), means Application Default Credentials. The values `"aws"`, for Claude Platform on AWS, and `"bedrock"`, for Claude Managed Agents on Amazon Bedrock, mean requests signed with AWS credentials. Those AWS credentials come from the default AWS credential provider chain or from the profile named in `aws_profile`.